# How to Follow OIDC Federation Setup in the Compliance API Activity Feed

OIDC federation lets tokens from an external identity provider authenticate to the Anthropic API. The Compliance API activity feed, `GET /v1/compliance/activities`, records each stage, and the `activity_types[]` query parameter selects the stage you want.

1. **Find the issuer.** Creating a federation issuer registers an external identity provider that federation rules can trust for workload authentication. Filter on `platform_federation_issuer_created`, and add `platform_federation_issuer_updated` and `platform_federation_issuer_archived` for later changes.

2. **Find the rule.** A federation rule allows tokens from an issuer to authenticate as a service account, a user or an OAuth app. Its creation is `platform_federation_rule_created`. A rule may additionally match on token claims or a condition expression, and the creation event does not include either of them.

3. **Track changes to the rule.** Edits appear as `platform_federation_rule_updated` and archival as `platform_federation_rule_archived`.

4. **See where the rule is enabled.** Enabling a rule for a workspace is `platform_federation_rule_workspace_added`, and disabling it for a workspace is `platform_federation_rule_workspace_removed`.

5. **Check usage.** The type `platform_federated_authentication` records two kinds of attempt: a federated workload identity trying to exchange an OIDC token for Anthropic API credentials, and an OAuth app trying to authenticate with a token from its identity provider.

Steps 1 and 2 can start from this request:

```http
GET /v1/compliance/activities?activity_types[]=platform_federation_issuer_created&activity_types[]=platform_federation_rule_created
```

A page can contain fewer than `limit` activities while `has_more` is `true`, so continue paging until `has_more` is `false`.